**Skills in a Claude plugin**

A skill in a Claude plugin is a `SKILL.md` file placed in its own folder under `skills/`. Its frontmatter carries `name` and `description`, and the folder must be named the same as the `name` field. Plugin skills load in chat, Cowork, and Claude Code. The skill below belongs at `skills/file-expense/SKILL.md`:

```markdown
---
name: file-expense
description: File an expense report. Use when the user mentions a receipt, reimbursement, or expense, or asks to submit spending for approval.
---

To file an expense:

1. Read the amount, date, merchant, and currency from the receipt.
2. Call the expenses connector's `create_report` tool with those fields.
3. Reply with the report number and its approval status.
```